**Different wait times for a slow tool server and a fast one**

Mei's research agent, built on the Claude Agent SDK for TypeScript, connects to two MCP (Model Context Protocol) servers. One looks up short glossary entries and replies almost at once. The other queries a data warehouse and takes much longer. She wants each one to have a time limit that suits it, rather than treating both alike.

Version 0.3.198 added a `request_timeout_ms` option to the `mcp_set_servers` control request, the request that sets a session's MCP servers. The option is per server, so each server in the request can carry its own request timeout, in milliseconds as the `_ms` suffix indicates.

Mei gives the warehouse server a long `request_timeout_ms` and the glossary server a short one in the same `mcp_set_servers` request. She needs version 0.3.198 or later of the SDK to do so.